# Questions and answers: what Claude Code acts on from `PreCompact` and `WorktreeRemove` hooks

Hooks are handlers that Claude Code runs at lifecycle events. `PreCompact` fires ahead of a compact operation, which summarizes the conversation. `WorktreeRemove` fires when Claude Code cleans up a worktree that a `WorktreeCreate` hook made.

**Does returning `continue` or `systemMessage` do anything in these hooks?**
It does not. Claude Code drops both fields from a `PreCompact` hook, and it discards the JSON output fields of a `WorktreeRemove` hook, those two included.

**How does a `PreCompact` hook prevent compaction?**
It can exit with code 2, or it can return this JSON:

```json
{ "decision": "block" }
```

With exit code 2 on a manual `/compact`, whatever the hook wrote to stderr is displayed to the user.

**Can the hook target only one kind of compaction?**
Yes. The `manual` matcher covers `/compact`. The `auto` matcher covers idle compaction and the auto-compact that starts when the conversation reaches the auto-compact window.

**Why did a request fail after my hook blocked automatic compaction?**
That compaction was an attempt to recover from a context-limit error that the API had already returned, so blocking it exposed the error. Had it been a proactive compaction before the limit, Claude Code would have skipped it and continued with the uncompacted conversation.

**What determines the outcome of `WorktreeRemove`?**
The exit code and the state of the directory named in `worktree_path`, the absolute path passed in the hook's input, decide it. Removal fails when the exit is non-zero and the directory still exists. A directory deleted before a non-zero exit counts as removed, and one that remains after exit 0 is yours to delete, since git is not used as a fallback.